The platform team behind an invoicing product keeps an inventory script that records cloud resources. It runs with `roles/claude.viewer` and reads agents and sessions without trouble, yet gets HTTP 403 when it asks which encryption keys the organization has registered.

On Claude Models on Google Cloud (Anthropic managed), the Viewer role covers `get` and `list` permissions on workspace resources. Encryption key registrations are governed by the `externalKeys` permissions, which are checked on the Anthropic organization:

```
externalKeys.create  POST   /v1/organizations/external_keys
externalKeys.get     GET    /v1/organizations/external_keys/{external_key_id}
externalKeys.list    GET    /v1/organizations/external_keys
externalKeys.update  POST   /v1/organizations/external_keys/{external_key_id}
externalKeys.delete  DELETE /v1/organizations/external_keys/{external_key_id}
```

Of the three predefined Google Cloud IAM roles, `roles/claude.admin` alone includes these five. Moving the script up to `roles/claude.user` would change nothing, because that role cannot get or list external keys either. The key inventory step needs a caller with `roles/claude.admin`.